`claude_artifact_partner_send_requested` appears in the Claude Compliance API feed (`GET /v1/compliance/activities`) when a member used "Send to" on an artifact to ask Claude to make a copy in a partner application. It is recorded whether or not Claude made the copy. The member's Claude app is what reports these requests, and some of them may not be recorded.